"Our support agents work in the browser and our developers work in the terminal. Where do I set the rules so both get our plugin?" Tomás, an Owner of a Claude Enterprise organization at a software company, assumed that one settings page covered everybody.

Two separate controls are involved. **Organization settings > Plugins & skills**, on Claude Team and Enterprise plans, governs which plugins members can use in claude.ai and Cowork. Plugin policy for the Claude Code command line is set through Claude Code managed settings. For the support agents in claude.ai and Cowork, Tomás sets the plugin's availability in **Plugins & skills**. For command-line policy affecting the developers, he looks to managed settings. An organization that wants a single plugin to reach both groups can decide between the two routes or use them together.